**Q: I often want to snap a picture of something, like a sign or a handwritten note, and ask Claude about it. What's the quickest route on Android?**

Use the camera button on the Claude Android widget, which is available on Android 8.0 Oreo and above. One tap on that button from your home screen does two things: it starts a new chat and opens your camera immediately. Take the picture, then share it with Claude for analysis. You don't have to open a conversation first and then reach for the camera, since the button handles both. Chats begun with the camera button count toward your usage limit, as do all interactions started through the widget.